# Code review: a channel setup script for the Claude Tag API (Python)

The pull request adds a script that configures Claude Tag, Claude's teammate role in Slack, through the Claude Tag API beta (`experimental-claude-tag-2026-10-21`, a header the SDK sends automatically). It also commits a file containing the team's Enterprise Admin API key.

```python
import anthropic

client = anthropic.Anthropic()

channel = client.beta.organization.claude_tag.slack_channels.create(
    slack={"workspace_id": "T01ABCD2EFG", "channel_id": "C05HJKL6MNP"},
    settings={"instructions": "Answer in the language of the question."},
)

print(channel.id)
```

**Blocking: take the key out of the repository.** The description argues that the key is harmless because the person who created it leaves next month. That departure will not disable it. Enterprise Admin API keys belong to the organization and stay valid once their creator is gone. For that reason the key must stay out of source control and should not be passed around. Supply it through the `ANTHROPIC_API_KEY` environment variable, where this script already looks for it.

**Discussion: one run does not lock the value.** The description says the instructions will be "fixed from now on." They will last only until the next change. People can alter the same setting in claude.ai or in Slack, and the later write prevails over the earlier one, whichever route each took. The reverse also holds: if this channel is already set up, the `create` call replaces the settings it sends and keeps the rest, so it can overwrite instructions that a colleague entered by hand.

**Suggestion:** if the repository is meant to define these settings, consider Claude Tag read-only mode. It prevents most hand edits, though it leaves some possible.